An ordinary, unencrypted PDF with no password can be sent to `claude-haiku-5-5` just as it can to `claude-fable-5-2` or `claude-opus-5-6`. The same holds for `claude-mythos-5-2`, `claude-sonnet-5-6`, and dated model names such as `claude-haiku-4-5-20251001` and `claude-opus-4-5-20251101`. Password-protected or encrypted files fall outside the format requirement. This reach across every active Claude model is a property of PDF support on Claude Platform.